**Leading and trailing runs of thinking blocks**

A leading run is a sequence of the oldest thinking blocks in a Claude API conversation, and a trailing run is a sequence of the newest. On models with preserved thinking, such as Claude Fable 5.2, these are the only removals the check accepts: a leading run, a trailing run, or both. After a compaction block, the leading run begins with the oldest thinking following that block. The survivors must form one contiguous window of the original blocks, and adjacent blocks within one turn count as one.